**`betaStandardSchemaOutputFormat` in the Anthropic TypeScript SDK**

`betaStandardSchemaOutputFormat` is the helper that lets a Standard Schema library, such as Valibot or ArkType, describe the structured JSON output requested from Claude. Standard Schema support currently lives under the SDK's beta namespace, which affects both the import path and the method you call. Import the helper from `@anthropic-ai/sdk/helpers/beta/standard-schema`, and send the request with `client.beta.messages.parse()` rather than `client.messages.parse()`.

```ts
import { betaStandardSchemaOutputFormat } from '@anthropic-ai/sdk/helpers/beta/standard-schema';
import Anthropic from '@anthropic-ai/sdk';

const client = new Anthropic();
// send the request with client.beta.messages.parse(...)
```